**I'm a bench biologist and have barely touched a chatbot. Isn't AI Fluency for Scientists really meant for computational people who code?**

No, you are part of the intended audience. AI Fluency for Scientists, a beta course on Claude Academy, is written for working scientists in the life sciences, and that covers bench, computational and clinical researchers alike. It requires no AI experience. The course begins with groundwork before you hand any work to an AI: you develop a plan for how you will collaborate with it and set rules for which data you feel comfortable sharing. Most lessons are hands-on exercises in Claude, so you practice as you go.